Iteration 0 of a rubric-graded spreadsheet comes back as `needs_revision`, the client stops reading the stream, and the agent goes on revising unobserved. In Claude Managed Agents (beta), that sequence comes from an exit test tied to grading rather than to session state. The session keeps running on `needs_revision`, so the loop has to continue until a `session.status_idle` event arrives whose `stop_reason` type is not `requires_action`. The mistake to remove is breaking solely on `span.outcome_evaluation_end`.